Priya builds the customer assistant at a furniture retailer. She is replacing her returns specialist subagent with instructions the main agent loads on demand, and she wants a starting layout instead of a blank file.

Anthropic's single agent loop kit, in the GitHub repository anthropics/single-agent-loop-kit, provides one at `skill/templates/skill-template.md`. The kit helps move a router-and-subagents system toward one agent loop that loads skills and tools on demand. Its skill template has YAML frontmatter with `name` and `description` fields, then a title section, then three headed sections:

```markdown
---
name: short-kebab-case-name
description: What this covers and when to load it, in the words a user would use. One or two sentences. Must not sound like any other skill.
---

# Name

## How to do it

## Rules and why

## Reference
```

Priya copies the file and fills in each part for returns. The kit is a reference implementation that is not maintained and does not accept contributions.